**Q: My MCP server clears out unfinished records after a set time. Where should I put that limit so people aren't caught by surprise?**

Put it in the description of the tool that returns the handle. A handle is the ID that your MCP (Model Context Protocol) server gives Claude when a tool creates a record, such as a cart or an event. With the time limit in that tool's description, Claude can tell people how long they have.

For example, if an online store keeps each shopping cart for 24 hours, the 24-hour limit belongs in the description of the tool that returns the `cart_id`. In a Python MCP server, the description is the triple-quoted text inside the `@mcp.tool()` function. Also return an error message that says what to do next when an expired handle arrives.